**What governs a tool call prompted by a subagent's report**

Permission checks and sandboxing for the session apply to any tool call Claude makes in Claude Code, including one that an instruction in a subagent's report led it to make. Limiting what the subagent has access to remains a separate job for you. The step that inspects reports before Claude reads them does not replace those limits, does not alter the power of an embedded instruction, and does not classify text as malicious or safe. That step is Claude Code's subagent output scan.